The OAuth token lifecycle guide in the partner-built Zoom plugin, part of Anthropic's knowledge-work-plugins repository, sets out five best practices for Zoom tokens. In order, they are to cache S2S tokens, refresh before expiration, always save the new refresh token, encrypt tokens at rest, and handle revocation gracefully. S2S OAuth is one of the Zoom flows that issues no refresh token, so apps using it request a new token instead. Each practice comes with a short JavaScript example.